**Zoom Virtual Agent login fails with a subdomain connection issue. Where do I look?**

Open the Virtual Agent preferences. The Zoom plugin for Claude, in Anthropic's knowledge-work-plugins repository, has a Virtual Agent troubleshooting page called "Common Drift and Breaks", and its entry on subdomain and login failures describes this exact symptom: login fails because of a subdomain connection issue. The fix it gives is to verify two things in those preferences. One is the subdomain allowlist, meaning the list of permitted subdomains. The other is the environment settings. Check both, since the guide names them together.